Caffeine is an AI app builder for on-demand app creation, available to Claude through a connector in the Claude marketplace. The user describes the software they want in plain language, and Claude and Caffeine then build and ship it. According to Caffeine's listing, what comes out is a complete full-stack web app, hosted in one place, with no servers or databases for the user to set up.